`terraform plan` stops if an argument that has become an object is still set as a string. This comes from breaking changes in the Anthropic Terraform provider release reported on December 15, 2026, which turned some arguments and attributes into objects. A second case is quieter: comparing one of them with a string produces no error and can make Terraform change, destroy, or create resources. The provider's changelog has the full list and the steps.